A yacht charter company's booking assistant team wants urgent messages from Anthropic sorted to the top. Their first attempt scans the message text for dates and finds none.

The deadline has its own field. In the Safety Cases API (beta, within the Compliance API), a Safety Notice is a message from Anthropic that can ask for an answer by a set time, held in `respond_by`. An excerpt of a sample notice:

```json
{
  "kind": { "type": "response_requested" },
  "respond_by": "2026-11-30T18:42:07Z"
}
```

That sample's `message` says Anthropic found no valid response to the Case in `case_ids`, asks for a response file before the `respond_by` time, and says to ignore the notice if a valid response file was written in the last hour. Sorting on `respond_by` works, provided the code handles `null`, which marks a notice without a deadline.